**Running Opus 5.5 or the newest Fable faster on Google Cloud**

Users of Claude Models on Google Cloud (Anthropic managed) gained an alternative to standard speed for Opus 5.5 and the newest Fable with Claude Code 2.1.352, everywhere except in Claude Desktop. Standard speed remains the fallback when the faster option is refused. Claude Code calls this option fast mode, and its command is `/fast`.